`risk_detection.retention_age` sets how long self-hosted Claude Managed Agents keeps the reviews and past checks produced by risk detection, the feature that flags risky agent sessions. Its environment variable is `CMA_RISK_DETECTION__RETENTION_AGE`; on Docker Compose and Kubernetes, use the server's settings file instead. The setting has no default value, so nothing is deleted: your database keeps reviews with no expiry, and a review stays even after you delete its session.